# Worked Example: Collecting Memory Store IDs for a Time Window

A team using the Anthropic Terraform provider (`anthropics/anthropic`, in public beta) wants the IDs of up to 50 memory stores created between two times. The `anthropic_beta_memory_stores` data source lists memory stores and can apply both conditions.

```hcl
variable "window_start" {
  type = string
}

variable "window_end" {
  type = string
}

data "anthropic_beta_memory_stores" "window" {
  created_at_gte = var.window_start
  created_at_lte = var.window_end
  max_items      = 50
}

output "store_ids" {
  value = [for s in data.anthropic_beta_memory_stores.window.items : s.id]
}
```

**The window.** `created_at_gte` keeps stores created at or after the start time, and `created_at_lte` keeps those created at or before the end time. Both are Strings and both bounds are inclusive, so a store created exactly at either edge qualifies.

**The cap.** `max_items = 50` stops the fetch at 50 items. Removing the line, or setting it to 0, would fetch all of them.

**The omitted argument.** The block never mentions `include_archived`. That Boolean defaults to `false`, so archived stores are left out of the results. Adding `include_archived = true` would bring them in.

**The output.** The loop reads `items`, the read-only list in which every object carries `id`, `name`, `description`, `metadata`, `created_at`, `updated_at` and `archived_at`. Only `id` is kept here. Each one is a unique identifier of the form `memstore_...`, and it is the value used to attach that store to a session.